Two weeks before a conference, the developer of a speaker-scheduling assistant wonders whether its fixed reasoning allowance has to be removed right away. The assistant runs on Claude Opus 4.6, and its Python requests include this argument:

```python
thinking={"type": "enabled", "budget_tokens": 10000}
```

This is extended thinking, where the developer sets the budget. The Claude API still accepts it on Claude Opus 4.6, Claude Sonnet 4.6, and Claude Mythos Preview, so the requests continue to work as written. It is deprecated on the Claude 4.6 models, however, which makes a move worth considering.

The replacement is adaptive thinking, `thinking={"type": "adaptive"}`, where Claude determines when and how much to think. All three models support it, and it reliably performs better in Anthropic's evaluations. The move becomes mandatory on Claude 4.7 and later models, which return a 400 error for `budget_tokens`.